**Catalog seeding in the MCP Inspector CLI and TUI**

The CLI and TUI clients of the Model Context Protocol (MCP) Inspector seed a new catalog (the writable server list) with no servers in it, unlike the web backend, which adds samples. These two clients are non-interactive or list-driven, so sample entries would be noise. For all clients, seeding occurs only if the catalog file does not exist yet, and a read-only `--config` file is never seeded.

```json
{ "mcpServers": {} }
```